**Q: My understanding is that a mod's `prompt.attachment` hook isn't asked again about an attachment when a Claude Code session is resumed. Is that correct?**

Yes, as of Claude Code 2.1.333, with two exceptions. A `prompt.attachment` hook can rewrite an attachment or leave it out. Since that release, a resume reuses the hook's rewrite or leave-out without asking again.

The reuse does not apply when a new mod hooks it, or when the mod API call below is made:

```js
$.ui.invalidate('prompt.attachment')
```

A mod author who doesn't want the earlier rewrite or leave-out reused on resume can call that invalidation. Otherwise, the earlier result carries over into the resumed session.